**Q: Some of our Office installs are builds without nested app authentication. We don't use Claude accounts. What identity does Claude for M365 use for history?**

Those builds cannot supply the Microsoft Entra ID sign-in that the add-in reads in third-party platform deployments without a Claude account, and other builds sometimes fail to supply it too. When Office fails, Claude for M365 uses the hash of the directory object ID that it saved in local storage the last time Office did supply the sign-in.

If Office has not supplied it since that local storage was created, the add-in falls back to a per-installation identifier, also kept in local storage. This is the same random device identifier that model requests, feature-flag requests, and usage events carry.